**Our automation provisions unique secrets per machine by habit. Should each MCP tunnel replica get its own token and certs?**

There is no need. For MCP tunnels on Claude Platform (research preview), a multi-VM Docker Compose deployment shares credentials: one tunnel token and one set of certificates work on every replica.

Each host needs three things. Copy over the `mcp-tunnel/` directory, set `TUNNEL_TOKEN`, and start the stack. In the programmatic flow that looks like this, run inside the copied directory:

```bash
export TUNNEL_TOKEN=$(sudo cat data/tunnel-token)
docker compose up -d
```

In the manual flow, set `TUNNEL_TOKEN` to the token you copied from the Claude Console instead. The compose file gives the variable no default, so repeat the export on each host after a reboot or in a new shell.